**Reusing `messages` for the next user turn**

`messages`, the conversation history passed to `client.messages.create` in the Claude API Python SDK, is all that a tool-using agent with thinking needs for a follow-up. After one question has been answered, the list already contains Claude's earlier thinking blocks, its tool calls and their results. The program appends the next question to that list and runs the existing tool loop again, with no other edits to the code.

```python
messages.append(
    {"role": "user", "content": "How about MUG-9? Can both share one order?"}
)
```